Fixing a failing test in a local repository involves running the test command, opening the file at fault and changing it. On the Claude API, the application's own code performs both kinds of action on Claude's behalf: it executes the shell commands Claude emits, and it carries out the file views, creations and edits Claude requests. Anthropic supplies a reference implementation for each part. The command half is the bash tool and the file half is the text editor tool, both client-side.